A resumption token belongs to Resumable Messages, a beta feature of the Claude Messages API. The token can appear in the `message_delta` event of a stream that reached `max_tokens` or the server timeout, and a later request sends it to resume the stream. If the stream fails on a request that sent a resumption token, the recovery step is to send that request again with the same token.